**One Claude Code plugin stays behind while its marketplace auto-updates**

A plugin can remain at its installed version although its marketplace has auto-update on and other plugins from that marketplace are receiving new versions. One cause lies in the plugin's own entry in the marketplace catalog. Claude Code's automatic update pass leaves a plugin alone when that entry declares a `headersHelper` command, so check the entry for that field.